**Q: Is there one generic "Bundle is full" error in the Claude Tag API that I can match on?**

Credentials and domain entries each have their own code, so match on both. The two share status `400`, which means that the status alone won't separate them. Read `error.details.error_code`:

* `credential_limit_exceeded` means that the Bundle is at its credential limit. The message is "the bundle holds as many credentials as it can".
* `domain_limit_exceeded` means that the Bundle is at its domain limit. The message is "the bundle holds as many Bundle Domains as it can", where Bundle Domains are the Bundle's domain entries.

The Claude Tag API is a beta feature, and only Claude Enterprise organizations can use it.